**The `ANTHROPIC_API_KEY` secret in pr-review-crew's CI setup**

`ANTHROPIC_API_KEY` is the secret that holds your key when the pr-review-crew quickstart from anthropics/claude-quickstarts runs in CI through its workflow, `ci/review.yml`. The quickstart's README attaches a warning to it: anyone who can push a branch can edit the workflow in their own pull request. It names two ways to respond. One is to keep the key in an environment with required reviewers, and the other is to use a key with a low spend limit.